Tomás writes tests for a customer-support bot. His pytest suite fakes Claude's HTTP replies, but after the upgrade to v1 of the Anthropic Python SDK the fakes stopped intercepting the SDK's requests.

Mocking libraries such as `respx` and `pytest-httpx` patch `httpx`, while v1 of the SDK uses `httpx2`. The call `httpx2.alias_httpx()` makes `import httpx` resolve to `httpx2`, but it has to run before anything imports `httpx`. Under pytest, the least intrusive way is an early plugin, which loads before the mocking libraries and the test modules are imported. Tomás creates one file:

```python
# tests/_alias_httpx.py
import httpx2

httpx2.alias_httpx()
```

Then he tells pytest to load it:

```toml
# pyproject.toml
[tool.pytest.ini_options]
addopts = "-p tests._alias_httpx"
pythonpath = ["."]
```

With those two edits in place, the mocking libraries patch the package that the SDK really uses.